**Adding a plugin and listing an organization's plugins in Go**

One path, /v1/organizations/plugins, handles both adding an organization plugin and listing the existing ones, and the HTTP verb decides which happens. A POST creates a plugin and yields a single `*anthropic.BetaPlugin`; the Anthropic Go SDK exposes it as the beta method `client.Beta.Organization.Plugins.New`. A GET yields a page of plugins typed `*pagination.PageCursor[anthropic.BetaPlugin]`; that request is `client.Beta.Organization.Plugins.List`, also in beta. The parameter types are `anthropic.BetaOrganizationPluginNewParams` for creation and `anthropic.BetaOrganizationPluginListParams` for listing.

```go
client.Beta.Organization.Plugins.New(ctx context.Context, params anthropic.BetaOrganizationPluginNewParams) (*anthropic.BetaPlugin, error)
client.Beta.Organization.Plugins.List(ctx context.Context, params anthropic.BetaOrganizationPluginListParams) (*pagination.PageCursor[anthropic.BetaPlugin], error)
```